**Other services I've used take an `Authorization: Bearer` line. Same thing when I authenticate to the Claude API with my API key over HTTP?**

For raw HTTP calls to the Claude API, the authentication header is `x-api-key`, and its value is simply your API key. A convenient setup is to export the key as an environment variable and let the shell expand it inside the double-quoted header:

```bash
export ANTHROPIC_API_KEY="your-api-key"

curl https://api.anthropic.com/v1/messages \
  -H "x-api-key: $ANTHROPIC_API_KEY" \
  -H "Content-Type: application/json" \
  -H "anthropic-version: 2026-10-21" \
  -d '{"model":"claude-opus-5-6","max_tokens":16000,"messages":[{"role":"user","content":"Hello"}]}'
```

If that key is scoped to the whole organization, the request also needs `anthropic-workspace-id` with a `wrkspc_...` workspace ID, except on Admin API requests, which refuse that header.